**The ActionsManager class in the email-agent demo**

The email-agent demo in the anthropics/claude-agent-sdk-demos repository lets users trigger specific operations, called actions, with one click in a chat interface. Its Actions Specification (v2) separates two ideas. A *template* is a TypeScript module that exports a `config` (metadata and a parameter schema) and a `handler` function. An *instance* is one concrete use of a template, created by the chat agent with its parameters filled in.

The `ActionsManager` class in `ccsdk/actions-manager.ts` loads templates, stores instances, executes them and logs each execution. It holds its state in two in-memory Maps: `templates` maps a template ID to `{ config, handler }`, and `instances` maps an instance ID to an `ActionInstance`.

```typescript
private actionsDir = join(process.cwd(), "agent/custom_scripts/actions");
private logsDir = join(process.cwd(), "agent/custom_scripts/.logs/actions");
```

Both directories are resolved against `process.cwd()`. The constructor calls `ensureLogsDir()`, which runs `mkdir(this.logsDir, { recursive: true })` when the logs directory doesn't exist.

Four small methods work with the Maps. `getTemplate(id)` returns one template's config or `undefined`, and `getAllTemplates()` returns every loaded config. `registerInstance(instance)` saves an agent-created instance under its `instanceId`, and `getInstance(instanceId)` returns it again, or `undefined` if there is no match.

The two Maps meet in `executeAction(instanceId, context)`. The method finds the instance, uses `instance.templateId` to find the template, writes `Executing action: <label>` through `context.log`, and calls `template.handler(instance.params, context)`. The `ActionResult` from the handler is returned to the caller. The `context` argument is an `ActionContext`, the object that gives handlers functions such as `log`, `notify` and `sendEmail`.